Beta headers apply to only four `type` values among the tools Anthropic provides on the Claude API.

| Tool `type` | Beta header |
| --- | --- |
| `advisor_20260301` (advisor tool) | `advisor-tool-2026-03-01` |
| `mcp_toolset` (MCP connector) | an `mcp-client-*` header that your platform accepts |
| `computer_20251124` (earlier computer use) | `computer-use-2025-11-24` |
| `computer_20250124` (earlier computer use) | `computer-use-2025-01-24` |

Web search, web fetch, tool search, memory, bash, text editor, browser use, wait and `computer_toolset_20260801` need none.